**Accessibility settings and Claude Code mod message styles**

Accessibility settings take priority over the message style that a Claude Code mod applies with `$.theme.set` in the Claude Desktop app's Code tab. Higher contrast, whether turned on in the app or in the operating system, makes messages show without the style. An accessibility font such as OpenDyslexic stays in place, so messages keep that font rather than the mod's `fontFamily`. To view the complete style as the mod defines it, turn these settings off.